**Four mistaken assumptions about per-message effort, corrected**

Developers adopting per-message effort, the beta feature that sets a new effort level mid-conversation with an effort-only `system` message, sometimes carry these beliefs into their designs.

**"I'll need several beta flags."** One is enough: `mid-conversation-output-config-2026-07-01`. A beta header gives access to experimental features and new model capabilities ahead of their arrival in the standard API. In the Python SDK it goes in `betas` on `client.beta.messages.create`:

```python
betas=["mid-conversation-output-config-2026-07-01"],
```

Amazon Bedrock (`bedrock-runtime`) needs the same value but reads it from the `anthropic_beta` array in the request body.

**"My Managed Agents session can use the same system message."** It cannot, because per-message effort is unavailable in Managed Agents. The way to get a chosen effort level there is to set it for the session with an override of the agent's model settings.

**"Google managed must support fewer models than Anthropic managed."** For this feature, Claude Models on Google Cloud behaves the same under either arrangement. Each offers the beta on the ten models that the Claude API lists: Claude Fable 5.2, Mythos 5.2, Fable 5.1, Mythos 5.1, Opus 5.6, Opus 5.5, Opus 5, Sonnet 5.6, Sonnet 5.5 and Haiku 5.5.

**"Both Claude Mythos versions live on the same AWS route."** They are split. For per-message effort, Amazon Bedrock lists Claude Mythos 5.1, while Amazon Bedrock (`bedrock-runtime`) lists Claude Mythos 5.2. Claude Platform on AWS has no Mythos model on its list. A team upgrading from Mythos 5.1 to Mythos 5.2 on AWS therefore has to change routes to keep the feature, and must then send the beta value in the body.